Copying the `Resource` line from an existing inference policy seemed harmless to a developer at a 3D-printing marketplace. Her new onboarding script, meant to set up and enumerate workspaces on Claude Platform on AWS, now gets nowhere, although both actions appear in its AWS IAM policy. The copied line is the cause: it names one workspace ARN, of the form `arn:aws:aws-external-anthropic:{region}:{account-id}:workspace/{workspace-id}`. `CreateWorkspace` and `ListWorkspaces` are account-scoped, meaning they act on the account and not on one workspace, so specifying a workspace ARN on them has no effect. Their resource must be `"*"`:

```json
{
  "Effect": "Allow",
  "Action": [
    "aws-external-anthropic:CreateWorkspace",
    "aws-external-anthropic:ListWorkspaces"
  ],
  "Resource": "*"
}
```

Her inference statement can keep its workspace ARN, with this statement added separately.